**How a delete request says which skill to remove**

A Claude API request that deletes a skill names its target in the URL itself: the last segment of the path carries a string that uniquely identifies the skill. Code that stores or validates these strings should not depend on a fixed pattern or character count, because skill IDs may change in both format and length over time. In the beta Delete Skill endpoint (`DELETE /v1/skills/{skill_id}`), this path parameter is called `skill_id`.